**Glossary: names that changed when Agent Skills left beta**

Agent Skills are folders of instructions, scripts, and resources that extend Claude through the Claude API. The Skills API no longer needs the `skills-2025-10-02` beta header. Requests that still send it keep the beta response shapes, and the terms below are the ones to learn when removing it.

**`display_name`.** The Skill's label. Code that read or wrote `display_title` under the beta uses this name instead.

**`latest_version_id`.** The pointer to a Skill's newest version, replacing `latest_version`. It holds an ID such as `skver_01AbCdEfGhIjKlMnOpQrStUv`.

**`source.type`.** The value to inspect for a Skill's origin. `source` was a string under the beta and is now an object such as `{"type": "custom"}`, so string comparisons against `source` have to be rewritten.

**Version ID.** A version's `id`. Save it, or use `latest`, wherever an epoch-microsecond string used to be stored.

**Skill reference.** The entry in a Messages request's `container` that selects a Skill. Its version can be a version ID or `latest`, and Anthropic Skills additionally take the catalog version.

The remaining terms apply to SDK releases whose beta namespace stopped sending the header, such as Python SDK 1.2.0 and later.

**`BetaContainerSkill`.** The Skill reference type in the beta Messages types, formerly called `BetaSkill`. It keeps the same three fields: `type`, `skill_id`, and `version`. Its non-beta counterpart is `ContainerSkill`.

**`BetaSkill`.** The Skill resource itself, corresponding to the non-beta `Skill`.

**`BetaSkillVersion`, `BetaDeletedSkill`, `BetaDeletedSkillVersion`.** The other types that `client.beta.skills` returns. The PHP SDK drops the prefix on the two version types, calling them `SkillVersion` and `DeletedSkillVersion`.